**The delayed-key fallback in MCP App instance supersession**

The delayed-key fallback lets an MCP App widget in Claude enter the supersession election without waiting indefinitely for its server key. In that election, copies of the same widget compare keys over a `BroadcastChannel`, and older copies disable themselves. By default, the widget's `toolresult` listener from the `@modelcontextprotocol/ext-apps` SDK announces only after the event arrives. The fallback swaps that listener for one that resolves a promise with the server key, then races the promise against a short timeout after `connect()`. The widget announces when either the key or the timeout comes first.